An enterprise architect is reviewing three proposals for Zoom chat apps: one fetches pictures for the marketing team, one connects to the company's resource planning system, and one tracks to-do items. He would like an existing example close to each.

The Zoom plugin's `build-zoom-team-chat-app` skill lists three samples in Zoom's GitHub organization that line up with them:

- `zoom/unsplash-chatbot`, the Unsplash Chatbot, is an image search bot.
- `zoom/zoom-erp-chatbot-sample`, the ERP Chatbot, shows enterprise integration.
- `zoom/task-manager-sample`, the Task Manager, is a full CRUD app, meaning that it creates, reads, updates and deletes records.

The picture proposal maps to the Unsplash bot, the planning system proposal to the ERP sample, and the to-do tracker to the Task Manager. Each repository lives under `https://github.com/zoom/`, alongside the Chatbot Quickstart and Claude Chatbot samples that the skill also names.